**Q: My builder brief is currently one paragraph describing my product. What else is it supposed to include?**

A product description covers only part of it. Claude Academy's "AI Fluency for builders" course lists four key areas for a builder brief, the reusable context document you give AI at the start of any project:

- What you are building and who it is for.
- Your role and what you own.
- Your constraints: team size, stack, timelines and non-negotiables.
- Where you want AI involved, and where you don't.

Check that your paragraph names the users as well as the product, then add your role, your constraints and the boundaries on AI involvement.